**Worked example: an executive update with no tools connected**

A product manager runs the stakeholder-update skill from Anthropic's Product Management plugin for a leadership audience. No tracker, chat or other tool is connected, so the skill has Claude request four things: accomplishments since the last update, current blockers or risks, key decisions made or needed, and what comes next.

The project here is invented for illustration. The manager reports that a new search page shipped, a vendor integration is slipping, and a scope decision is pending. Placed in the skill's executive template, that becomes:

```
Status: Yellow

TL;DR: Search shipped; the vendor integration may slip without a scope decision.

Progress:
- New search page shipped, advancing the discovery goal

Risks:
- Vendor delay: build against a stub meanwhile. Ask: decision on scope by Friday.

Decisions needed:
- Integration scope: full or reduced; recommend reduced. Need by Friday.

Next milestones:
- Integration beta — end of month
```

Several choices follow the skill's tips. The status is Yellow because the color should be the writer's genuine assessment, not what executives want to hear; the skill says "Yellow is not a failure — it is good risk management." The progress line gives an outcome, since the skill advises leading with the conclusion and avoiding activity counts such as standups or resolved tickets. The ask names a decision and a day, in the manner of "Decision on X by Friday", where "support needed" would be too vague. Only the risk that needs help is listed; risks already in hand stay out unless executives need to know. The draft also fits both length limits that the skill gives, under 300 words in its workflow and under 200 in its tips.